**Code review: BM25 index for a RAG pipeline (Python)**

The change under review adds keyword search to a retrieval-augmented generation (RAG) pipeline built along the lines of the Claude Academy course "Claude with Amazon Bedrock". The pipeline already has a vector store for semantic search, which finds related content through embeddings. The new code uses the course's `BM25Index` class for BM25 (Best Match 25) lexical search, which finds exact keyword matches.

```python
# Create a BM25 store
store = BM25Index()

# Add documents to the store
for chunk in chunks:
    store.add_document({"content": chunk})

# Search the store
results = store.search("What happened with INC-2023-Q4-011?", 3)
```

**Setup matches the course.** The store is created with no arguments, the loop passes each chunk to `add_document()` as `{"content": chunk}`, and `search()` receives the query string followed by `3`. No edits are needed on these lines.

**The interface is worth keeping as it is.** `BM25Index` exposes `add_document()` and `search()`, an API similar to the one on the course's vector store. Since the lexical and semantic systems are meant to be used together, that consistency makes the job easy, and renaming the methods on one side would give it up.

**Follow-up requested: merge the results.** As submitted, BM25 works independently of the vector store. The next step is to merge its results with those of semantic search. That combination pairs the precision of keyword matching with the semantic understanding of embeddings and gives the RAG pipeline a more robust search.